A backend engineer joining a retail project has cloned Anthropic's GitHub repository anthropics/commerce-agents and wants to read the code that drives each conversation turn of the merchant agent, the agent a business's staff use to run the back office. She opens `merchant-agent/core` and finds no loop there.

That directory is the Python package `merchant_agent`, and it holds only what the merchant agent's three paths agree on. The agent is defined once and runs on the Messages API, the Claude Agent SDK and Managed Agents, so the path-specific code sits elsewhere. The turn loops live in two sibling directories, `runtime-messages-api/` and `runtime-agent-sdk/`. The server for the hosted path is in a third sibling, `managed-agents/`. From inside `merchant-agent/core` she reaches them as `../runtime-messages-api/`, `../runtime-agent-sdk/` and `../managed-agents/`.